**Portfolio Analysis Workflow in the financial Skills notebook**

The Portfolio Analysis Workflow is the second use case of "Claude Skills for financial applications", a Claude Cookbook notebook dated October 15, 2025. It applies Claude Skills to investment work through the Anthropic Python SDK and `claude-sonnet-5-5`. The workflow develops portfolio analytics workbooks, creates investment committee presentations, and implements risk metrics and rebalancing tools. The committee deck is made with the PowerPoint Skill, requested as `{"type": "anthropic", "skill_id": "pptx", "version": "latest"}`.